**Zoho Desk connector on the Claude marketplace: which tools does it expose?**

Four, according to its listing at claude.com/marketplace/plugins/zohodesk. The Zoho Desk MCP connector, which lets AI assistants interact with customer support data using natural language, names these tools:

```
ZohoMCP_executeTool
ZohoMCP_getFeatures
ZohoMCP_getSchema
ZohoMCP_listTools
```

Every name begins with the prefix `ZohoMCP_`. None of the four is named after a record type such as a ticket or a contact, although the listing says the connector can retrieve and manage tickets, contacts, accounts, and support activities.